Asking questions about production applications, and identifying, visualizing and remediating issues in critical services, are tasks that one Claude marketplace listing says users can carry out from Claude. In the listing's words, users can "Identify, visualize, and remediate issues in your critical services." The integration it describes is the Datadog connector, which works with Datadog telemetry.